Local AI processing, quality monitoring and compliance capture are the three purposes for which an Electron app would typically take raw data, such as frames or samples, from a Zoom meeting. This list of typical use cases comes from the Raw Data Pattern example in the Electron part of the meeting-sdk skill, which ships with the partner-built Zoom plugin for Claude in the GitHub repository anthropics/knowledge-work-plugins.